**Am I remembering right that Cogent's headline result with Claude was a 97% figure? What was it measuring?**

Yes, 97% is the number, and it measures how long critical vulnerabilities stay unfixed. The Cogent case study on claude.com reports that customers of Cogent, a cybersecurity startup whose agents use Claude, cut the time that critical vulnerabilities remain open by 97%. Put in terms of the remediation cycle, meaning the span from exposure to fix, the case study says this went from days or weeks down to minutes. The figure is the case study's report of Cogent's customer results, and it applies specifically to critical vulnerabilities.